An engineer at a freight insurer has set up the company's own encryption key and is labeling each stored item in a diagram by whose key protects it. He has marked everything as the company's, which is wrong.

For a Claude Enterprise MCP tunnel, the connection from Claude to MCP servers in a private network, customer-managed encryption keys cover part of the stored data:

| Key | What it encrypts |
| --- | --- |
| The organization's key | Tunnel names and certificate authority (CA) certificates added while the key is active |
| Anthropic's key | Token names, certificate fingerprints, and connector URLs |

Timing is a condition of the first row: the organization's key applies to tunnel names and CA certificates added during the period when that key is active. His diagram should move token names, fingerprints, and connector URLs to Anthropic's key.